Olu's personal Claude Code settings define a private plugin catalog called `acme-tools`, fetched from a URL with a credential header. He trusts a cloned repository whose `.claude/settings.json` defines `acme-tools` too, with a different URL and no headers. He worries that his credential could be sent to that other address.

On Claude Code v2.1.228 or later, the two definitions aren't blended. When several settings files define an `extraKnownMarketplaces` entry under the same marketplace name, Claude Code uses the entry from the highest-precedence file whole. It inherits no fields from the lower one, so a redefinition can't combine one file's `source.headers` credential with a URL that another file controls. The winning entry must therefore set every field it needs.

Olu should check his version. Before v2.1.228, Claude Code merged same-name entries field by field, so a higher-precedence entry could inherit fields it didn't set, including another file's `headers`.